The Agent Battle event server sits between participants' laptops and Anthropic's cloud in the Claude Managed Agents Minecraft workshop from anthropics/cwc-workshops. Every participant's Minecraft bot dials outbound over WebSocket to its `/relay/ws` endpoint. From the other side, a Managed Agent created per player reaches the server over MCP at `/p/<key>/mcp`. Three more paths live at the same URL: `/api` serves the leaderboard, `/` is the cast view shown on the projector, and `/admin` is the panel the host uses.